A larger Claude model or a higher effort level counts as a paid lever, a latency change that costs more, in a measured latency search on a Claude API workload. Its cost per task, however, is known only once it has run. The model x effort x thinking sweep therefore gives it the quick first pass, run on a subset of tasks, and judges it on the cost measured there.